Partner-operated platforms are excluded from Access Transparency, Anthropic's Compliance API record of human access to customer content by Anthropic personnel. The exclusion names two of them: Claude Models on Google Cloud (Google managed) and Amazon Bedrock. Customers who use Claude on either platform should refer to the transparency controls that the platform itself provides.